**Design note: placing Claude Tag settings in the scope tree**

Claude Tag runs Claude in Slack channels for organizations on Team and Enterprise plans. Its admin console arranges settings in a tree shown on the Channels tab under Claude's access: `Slack` is the root for the whole organization, paired workspaces come next, and channels sit under their workspace. Settings move through this tree in different ways, and the differences determine where each one should be placed.

*Model passes down until overridden.* `Model` names the model that new sessions start on, chosen from those the organization allows for Claude Code. A workspace or channel without its own value uses its parent's. An organization-wide default belongs in the `Model` row on the main Claude Tag page, with exceptions set on individual workspaces or channels.

*Auto mode allow rules spread downward.* These rules, found on a scope's Advanced tab, are written as plain sentences and pre-approve actions that Claude Tag's permission checker would otherwise flag or stop. A rule on a workspace reaches every channel beneath it, which is the reason to keep each rule narrow.

*Credentials resolve to the narrowest scope.* When several scopes hold a credential for the same host, Claude Tag acts with the one from the narrowest scope and has no fallback to a broader one. A channel-level credential therefore replaces the workspace's for that host in that channel. Within one scope, bind a single credential per host; the scope's access table then maps each host to exactly one credential, which admins and security reviewers can read directly.